**`archived_at` on a federation issuer**

`archived_at` is a field of the Claude API's `FederationIssuer` object, the record of an external OIDC identity provider that an organization trusts for workload identity federation. Its value is either a date-time string or null. If it is set, all workload identity federation rules that reference that issuer reject token exchange.

```json
"archived_at": "2019-12-27T18:11:19.117Z"
```